Exporting an entire organization's data on a Claude Team or Enterprise plan is done from Organization settings > Data and privacy, and the Primary Owner is the role that does it. This organization-wide export takes the place of a personal one for that role, so a Primary Owner who looks for "Export data" in personal settings will not find the button.